**Run time of the Level 2 end-to-end evaluation in the Claude Cookbook RAG guide**

The end-to-end evaluation of the Level 2 summary indexing pipeline in the Claude Cookbook's Retrieval Augmented Generation guide (July 2, 2024) covers 100 questions. In the recorded run, with Claude 3 Haiku generating answers and Claude 3.5 Sonnet judging them, it finished in about 8 minutes 37 seconds, or roughly 5 seconds per question. Running the evaluations in full may hit rate limits depending on the usage tier, and the full end-to-end evaluation can be skipped to conserve tokens.